A government agency that asks for details about someone who uses Anthropic's services has two possible routes to a disclosure. The ordinary route is valid legal process, and without it the information about customers or end users is withheld. The other route is narrow: an emergency that Anthropic believes may lead to imminent physical harm or death, in which sharing the information without delay may avert the danger. Both the rule and its exception come from Anthropic's policy for handling governmental requests for user information.